**Decision tree, please: response arrives in a Claude async-tools loop, then what?**

Anthropic's Python loop for async tools (slow Messages API tool calls answered as `running` and completed later) first prints the response's `text` blocks. Then it takes one of three paths:

1. `stop_reason` is neither `tool_use` nor `end_turn`: the loop ends, and the response stays out of `messages`. One example is `max_tokens`, which can cut a tool call short.
2. The response has no `tool_use` blocks: Claude ended its turn, so the loop waits for late results from running calls.
3. The response has calls: the loop answers them.

```python
if response.stop_reason not in ("tool_use", "end_turn"):
    print(f"Claude stopped early: {response.stop_reason}")
    return
calls = [block for block in response.content if block.type == "tool_use"]
```